**After I confirm the household, will estate-and-tax-brief ask my permission before pulling data? And what happens if one system is slow?**

It isn't meant to ask. The estate-and-tax-brief skill in Anthropic's Claude for Financial Advisors plugin tells Claude not to ask "should I start?" once the household is known, because the skill's approval gates come later: the CRM writes in Step 8 and any format conversion at the end. Claude is told to say first what it is about to gather and why, so that a slow pull doesn't look like a silent hang. It then pulls from all connected systems in parallel, which means a slow or missing system degrades only its own part of the brief, not the rest.